A mismatched type in a Claude API response can go unnoticed in Java for as long as no code reads the affected property. That is the Anthropic Java SDK's default: it skips upfront type checks and raises `AnthropicInvalidDataException` at the moment of direct access. To examine the complete response as soon as it is received, add one method to the call chain, `validate()`. With an `AnthropicClient` named `client` and `MessageCreateParams` named `params`:

```java
Message message = client
    .messages()
    .create(params)
    .validate();
```